Mei, a mobile developer, keeps her git preferences spread over several files. Starting a cloud session that uploads her local repository, she gets this from Claude Code:

```text
Not uploading this working tree: core.ignoreCase (which decides whether .gitattributes patterns match file names regardless of letter case) is set in <file>. The upload can’t follow that setting, so a file git changes before storing it (to encrypt it, for example) could be uploaded unchanged. Move the core.ignoreCase line into this repository’s .git/config or directly into your ~/.gitconfig, then retry.
```

Everything she needs is in the text: the setting, the file where it is set, and, in the final sentence, the fix. For `core.ignoreCase` she moves that line into the repository's `.git/config` or straight into `~/.gitconfig` and retries. A refusal over `core.attributesFile` or `attr.tree` ends with its own, different fix.